Aiko is a freelance designer whose client prototype starts with `npm run dev` and listens on port 5173. She would like one command that brings the prototype up and runs her browser test against it.

The webapp-testing skill in Anthropic's anthropics/skills repository bundles `scripts/with_server.py`, a helper that manages server lifecycle. The skill says to run it with `--help` first. Its single-server example fits Aiko's setup:

```bash
python scripts/with_server.py --server "npm run dev" --port 5173 -- python your_automation.py
```

The line has three parts. `--server` takes the command that starts the server, here `"npm run dev"`. `--port` takes the port, here `5173`. A bare `--` comes next, followed by the command to run, here `python your_automation.py`. That file needs only Playwright logic, since the helper manages the server automatically.